**Strong, reasonable or weak**

Rating each objection to a subpoena as strong, reasonable or weak is one of three things an outline entry must do. The entry also cites a pinpoint from the researched procedural rule as its legal basis and explains which categories and custodians it applies to. The result is an outline only, since the final objections letter is left to the user, who often works with outside counsel. This format is the objections framework that the `subpoena-triage` skill, in the litigation-legal plugin of Anthropic's claude-for-legal repository, asks Claude to draft.